Two engineers at a property management firm have argued for a week over a new Claude feature for tenant messages. One wants to script every step in code. The other wants to hand Claude some tools and let it decide. They keep comparing which design sounds more modern.

They are choosing between a workflow and an agent, and the decision comes down to how well they understand the task. A workflow is a series of calls to Claude that follows predetermined steps, and it fits when they can picture the exact flow Claude should go through. An agent gives Claude a goal and tools, and it fits when they are not sure what task or task parameters Claude will receive. If every message gets the same handling in a known order, a workflow suits it. If the requests are unpredictable, an agent does.